# Agents, sessions and the lifetime of a permission policy

Permission policies in Claude Managed Agents, which is in beta, are first written on the agent. When you create an agent, its `tools` configuration carries the policies that determine which tool calls can run. Updating the agent changes them later.

Sessions follow their own timeline. A running session holds on to the toolset configuration that it was created with, so an agent update reaches only sessions created after the update. Suppose that an operator starts a session in the morning while the agent toolset is set to `always_allow`, under which calls run without a check. At noon the operator updates the agent to `always_ask`, under which each call waits for approval. Sessions created in the afternoon ask for approval, while the morning session continues to run calls unchecked. The way to change the morning session is to update that session's tools.

The operator might also want a particular tool gone altogether. No policy achieves that, since a policy only controls when an enabled tool runs. Even `always_ask` leaves the tool on the agent. Removing it entirely means disabling the tool.

Sessions are stateful resources, and this matters for data retention as well as for configuration. A session's transcript persists until you delete it. Claude Managed Agents is not eligible for zero data retention (ZDR), with one exception: self-hosted Managed Agents under Legacy ZDR.